**I'm adding a category dropdown to an internal limits dashboard. What values does the filter take, and will each one have data?**

The `group_type` query parameter on the list endpoints of Claude Platform's Rate Limits API has six valid values: `model_group`, `batch`, `token_count`, `files`, `skills` and `web_search`.

Three of them never return entries. With `token_count`, `files` or `skills`, the response has an empty `data` list, because neither the organization list endpoint nor the workspace list endpoint returns limits for the Token Counting API, the Files API or the Skills API. An empty result there means only that these endpoints don't report those limits. For a dropdown, `model_group`, `batch` and `web_search` are the values that can show data, so offer those three or label the others as not reported.